Priya leads a marketing team and hears that a coworker's handy add-on has been passed around. Before asking the engineer who builds her company's admin dashboard to show who received it, she wonders which kinds of recipients the dashboard has to display.

Anthropic's documentation for the List Plugin Shares endpoint, part of the Claude Platform's beta organization API, names three. The owner of a member-owned Plugin can give a share to every member of the organization, to an RBAC Group (a role-based access control group), or to one member. A share can therefore reach the whole organization, one group, or a single person, and the dashboard should allow for all three kinds.

The engineer retrieves the shares for a given Plugin with this request:

```
GET /v1/organizations/plugins/{plugin_id}/shares
```